Sunday evenings spent building slides and a 15-minute Monday stand-up made up the old way one Anthropic marketer kept sales reps informed, with the deck posted to Slack afterward. As the team grew and he began supporting several sales teams, he no longer had time to pick out the opportunities that were right for each one, so the updates became less useful. That marketer, Adam Ward, went on to replace the routine with a digest built in Claude Code.